A developer-experience lead at a software company has two requests in her queue. One team has built in-house plugins and wants Claude Desktop pointed at the company's own endpoint for them. Another team asks who decides whether Auto mode may be used. Both answers are managed configuration keys that an administrator deploys through MDM, the plist or registry route for device settings.

Claude Desktop v1.10628.0 (2026-06-02) added the pair. `organizationPluginsUrl` is a string that holds the organization plugins endpoint, so the first team's address goes there. `autoModeEnabled` is a boolean described as "Allow Auto mode": true allows the mode, and false does not. She passes both key names to the device administrator and notes that the fleet must run v1.10628.0 or newer, the release in which the two keys first shipped.